Before recommending an add-on to his firm's partners, a legal operations analyst wants to know how much ground it covers. He opens the Definely plugin's page in the Claude marketplace, where it is described as structured contract review tools for legal teams, and counts 20 tools. They fall into six areas. Five concern document structure and text, such as `get_document_table_of_contents`. Three concern defined and undefined terms, such as `get_list_of_defined_terms`. Two handle cross-references, including `find_cross_references_in_this_section`. Five search a vault, among them `find_precedent_in_vault`. Three deal with proofing and issues, such as `get_issues_list`. The last two, `definely_upload_document` and `definely_prepare_document`, cover uploading and preparing a document. With that breakdown he can show the partners which parts of contract review the Definely plugin addresses.